**Can I get my file hosts approved privately first, and list my Claude connector once uploads are finished?**

The order is the reverse. Anthropic approves file hosts (the hosts that Claude sends files to or gets files from) for a listing, so an unlisted connector must first be submitted for the Connectors Directory. Claude transfers files for the listing only after its hosts are approved.

Approval isn't private, either. Once approved, the hosts work for everyone who uses your connector and has file transfers. To keep unfinished upload and download tools away from real users, have your MCP server show the file tools only to your test accounts until you're ready to launch.